**Looping over a Go tool conversation with an error check on each pass**

Every pass of the loop below receives a message and an error while the Claude Go SDK's beta tool runner executes whichever tools Claude calls:

```go
for message, err := range runner.All(ctx) {
	if err != nil {
		log.Fatal(err)
	}
	fmt.Println(message)
}
```

Obtaining `runner` takes a `[]anthropic.BetaTool` followed by `anthropic.BetaToolRunnerParams{BetaMessageNewParams: anthropic.BetaMessageNewParams{...}}`, where settings such as `Model: anthropic.ModelClaudeOpus5_6` and `MaxTokens: 1024` go. The call that accepts those two arguments is `client.Beta.Messages.NewToolRunner`.